**Logging so that fallback problems can be reported**

A service that uses server-side fallback on the Claude API, the beta that retries refusals on another model, may someday see a refusal that its developers can't explain. Asking support for help at that point takes two pieces of data about the call, so it makes sense to log them as responses arrive. One is the request ID. The other comes from the response body: its `stop_details`.